A finance lead at a software firm has a few hundred database objects sitting on Oracle and wonders whether a move that small could ever justify outside help. Anthropic's case study of Caylent, a cloud consultancy that works on Amazon Web Services, describes a comparable job. A software asset management company had 257 Oracle objects, and the migration had been scoped at roughly 1,486 hours. Caylent Accelerate, Caylent's agentic delivery system built on the Claude Agent SDK, finished it in about 268 hours. The case study counts that as an 82% cut, worth $202,000 in savings. Accelerate works as a pipeline of specialized Claude agents: it parses the inventory, classifies objects by complexity, retires dead code, translates and tests the active objects, and has a guardrail agent validate each translation, while engineers check edge cases and final output.